**How tool search leaves the cached prefix untouched**

Tool search, a Claude API tool for discovering tools during a conversation, works with tools marked by `defer_loading`. Deferred tools are left out of the system-prompt prefix. Once one of them is discovered, its definition is appended inline to the conversation history as a `tool_reference` block. Nothing is added to the prefix, so the prefix cache is preserved and prompt caching keeps working across turns.